**Any real numbers on reordering a Claude API system prompt for caching?**

The Claude Cookbook's cost optimization guide, published August 9, 2026, recorded a comparison. It asked one question about three insurance claims, each with a per-claim intake packet of about 1.1K tokens alongside a shared policy manual. With the packet placed before the manual in one cached block, all three requests paid a cache write and the total was $0.2784. With the manual first, the `cache_control` breakpoint after it, and the packet last as an uncached block, the total was $0.1273, or 54% cheaper. The saving came from writing the manual to the prompt cache once, on the first claim, and reading it on the second and third. This was a single run, so expect some variation in yours.